`org_warning_appeal_submitted` is an activity type in the Claude Compliance API feed, returned by GET `/v1/compliance/activities` as an `OrgWarningAppealSubmitted` object. It records that a member sent Anthropic a request to review a usage policy warning. The `warning_appeal_id` field is a string holding the tagged ID of that request, in a form such as "wapl_01HX...". The object also has an `actor` and optional `id`, `created_at`, `organization_id` and `organization_uuid` fields.